An engineer at a music licensing company just wrote a renewed certificate and key to two installs that connect Claude to the song catalog. The commands returned cleanly, but she wants evidence that the running software picked up the files.

The evidence is in the proxy's log. For an MCP tunnel in Claude Enterprise that uses your own certificates, the `mcp-proxy` log shows this line within 2 minutes of writing the files:

```text
TLS certificate reloaded
```

She reads the log on each install, so two installs mean two checks. No restart is needed for the reload.

One case on Helm is handled differently. If the pods are in `Init`, she deletes them so that they restart, and she skips the log check. Otherwise, a missing line means she should look at what the log does show, such as `reload cert failed`.